**Q: Is there a dedicated "warm cache" call in the Cookbook pattern, or do I have to generate a whole throwaway answer?**

Neither. The Claude Cookbook's speculative prompt caching example (May 15, 2025) warms the cache with an ordinary `client.messages.create` call limited to one output token. It deep-copies the default arguments (the `system` prompt and `max_tokens` of 4096), lowers `max_tokens` to 1, and sends only the context message, with no question attached:

```python
MODEL = "claude-sonnet-5-5"
DEFAULT_CLIENT_ARGS = {
    "system": "You are an expert systems programmer helping analyze database internals.",
    "max_tokens": 4096,
}

async def sample_one_token(client: AsyncAnthropic, messages: list):
    args = copy.deepcopy(DEFAULT_CLIENT_ARGS)
    args["max_tokens"] = 1
    await client.messages.create(messages=messages, model=MODEL, **args)
```

The context message carries `"cache_control": {"type": "ephemeral"}` on its text block. Copying the arguments leaves the 4096 default intact for the real request.